**Which endpoints fall under the Managed Agents data terms?**

*Experienced API user here, mapping routes to data handling rules. I figured only the sessions route counts for Managed Agents, since that's where transcripts come from. Am I missing any?*

You're missing two. The data handling terms for Claude Managed Agents (beta) apply to three endpoints:

- `/v1/agents`
- `/v1/sessions`
- `/v1/environments`

The terms themselves have two parts. First, Managed Agents is not eligible for zero data retention (ZDR), other than self-hosted Managed Agents under Legacy ZDR. Second, it is not eligible for HIPAA, which holds for all Managed Agents sub-features. You're right that sessions are stateful and that transcripts persist until you delete them, but your map should mark the agents and environments endpoints with the same terms.